**When Claude Code runs a dynamic workflow with dozens of agents, does all their output pile up in my chat? I'm worried about blowing my context window.**

It doesn't. A dynamic workflow is a JavaScript script that orchestrates many subagents, and the workflow runtime executes that script in an isolated environment kept apart from your conversation. What one agent hands to the next is held in script variables, so those intermediate results never land in Claude's context.

Separately, the runtime records each agent's result as the run moves forward. That record is what lets you resume the run later within the same session, with finished agents usually returning their saved results.